A help desk product already has a Java method that returns a `MessageCreateParams` for tagging a support ticket. When a developer tries to reuse that object for bulk tagging of old tickets, the compiler rejects the call to `.params(...)`.

In the Java SDK for the Message Batches API, which processes Messages API requests asynchronously, `BatchCreateParams.Request.Builder.params(...)` takes only `BatchCreateParams.Request.Params`. A `MessageCreateParams` is not accepted. The port is small, because the `Request.Params` builder has the same methods, including `.model()`, `.maxTokens()`, `.addUserMessage()` and `.addTool()`.

```java
BatchCreateParams.Request request = BatchCreateParams.Request.builder()
    .customId("ticket-881")
    .params(BatchCreateParams.Request.Params.builder()
        .model("claude-opus-5-6")
        .maxTokens(16000L)
        .addUserMessage("Tag this ticket: the export button does nothing")
        .build())
    .build();
```

The developer changes the builder type and keeps the chain of calls as it was.